Claude 3 Haiku, once fine-tuned in Amazon Bedrock on a customer's training data, can generate consistently structured, brand-aligned outputs tailored to exact specifications, according to Anthropic's July 10, 2024 announcement. Standardized reports and custom schemas are the examples Anthropic gives. It says this consistent formatting supports compliance with regulatory requirements and internal protocols.